A university library is building a tool that checks several thousand catalog records against each other for inconsistencies. A single agent working through them takes too long. The developer knows more agents are needed but is unsure how to organize them.

In Claude Managed Agents (beta), dynamic workflows are the choice for most work that needs more than one agent. The agent writes a program that runs many agents in phases and combines their results, and the server runs it in the background. Three kinds of work fit: work with many pieces, parallel work, and a long task that should complete sooner. Audits, migrations, deep research and cross-checking are typical examples, and the catalog job is a cross-check with many pieces. Subagent delegation would be preferable if the lead agent had to follow up with a helper after its report, which the catalog check does not require.